While describing her practice from memory, a trademark attorney gives a filing deadline and a registration number, then wonders whether a slip would quietly end up in every later memo. The cold-start-interview skill of the ip-legal plugin, in Anthropic's claude-for-legal repository, tells Claude to sanity-check such statements before they enter the configuration. That covers rule citations, statute numbers, case names, deadlines, thresholds, jurisdictions and registration numbers, whenever the item is something it can check. If her answer conflicts with Claude's understanding or with a document she pasted, the conflict is raised like this: "You said the threshold is X; my understanding is Y — can you confirm which goes in the profile? `[premise flagged — verify]`" The skill's reason is that a wrong fact written into CLAUDE.md, the practice profile, propagates into every future output.